### Do messages queue up while a session is capped out?

*I figured a `user.message` sent to a paused session would wait until I top up the budget. Instead I got an error.*

It doesn't wait. While a Claude Managed Agents (beta) session is at or over its budget, any event that would start new work, `user.message` included, is rejected with status 400. The error names the settle events, those that settle work already in progress, which the session still accepts:

- `user.tool_confirmation`
- `user.tool_result`
- `user.custom_tool_result`
- `user.interrupt`

Settled results are recorded without a new model request, and the session stays paused. Change or remove the budget with a session update to continue; removal is one-way, so change it if you want to keep a cap.